To let other people read a thread that lives in a personal Claude project, its owner can send them a link. The readers that the Claude changelog names are viewers who are signed in, and the access it describes is reading. This option to share a thread from a personal project by link is in beta.